Rafael, a meteorology teacher, wrote a small weather program for Claude to call and opened the desktop app, expecting new controls. Nothing had changed, and he suspects the app is broken.

Claude for Desktop shows its Model Context Protocol (MCP) UI elements only when at least one MCP server is properly configured, and Rafael has not yet told the app about his. Servers are listed in `claude_desktop_config.json` under the `mcpServers` key. Each entry sits under the server's name and has a `command` and `args` that tell Claude for Desktop how to launch it.

```json
{
  "mcpServers": {
    "weather": {
      "command": "java",
      "args": [
        "-jar",
        "/ABSOLUTE/PATH/TO/PARENT/FOLDER/weather/build/libs/weather-all.jar"
      ]
    }
  }
}
```

This macOS/Linux example declares a server named "weather" that is started by running `java -jar` on that JAR. Rafael saves the file and restarts Claude for Desktop.